**Cache write prices on Claude Haiku 5.5**

A cache write is the storing of prompt tokens in the prompt cache. On Claude Haiku 5.5 its price depends on the cache duration and on the prompt length (MTok means one million tokens):

| Cache duration | Prompt up to 100,000 tokens | Prompt over 100,000 tokens |
| :---- | :---- | :---- |
| 5 minutes | $0.125 / MTok | $0.625 / MTok |
| 1 hour | $0.20 / MTok | $1 / MTok |